The support agent that Hana runs for a travel site used to condense its history at 100,000 tokens, and she wants the same threshold after moving from `0.x` to version 1 of the Anthropic Python SDK. Her old tool runner argument, `compaction_control={"enabled": True, "context_token_threshold": 100_000}`, has been removed.

Server-side compaction, which summarises the conversation inside the API, replaces it. On the beta tool runner she enables the `compact-2026-01-12` beta and sets a trigger on input tokens:

```python
runner = client.beta.messages.tool_runner(
    ...,
    betas=["compact-2026-01-12"],
    context_management={
        "edits": [
            {"type": "compact_20260112", "trigger": {"type": "input_tokens", "value": 100_000}}
        ]
    },
)
```

Her old threshold becomes the trigger's `value`. That trigger must be at least 50,000 tokens, so 100,000 carries over, while a setting of 30,000 would have to be raised. Other compaction options include `pause_after_compaction` and custom `instructions`.